**Q: A teammate attached a Claude Tag Bundle to a Slack channel, and my cache, which refreshes on `updated_at`, never noticed. What went wrong?**

The cache relies on a signal that doesn't cover this change. In the Claude Tag API (beta, Claude Enterprise organizations only), attaching a Claude Tag Bundle to a channel or detaching one doesn't by itself move the channel's `updated_at` timestamp. Track attachments by checking where the Bundle is attached.

There's a second gap to plan for. If a channel is shared across workspaces of a Slack Enterprise Grid, `updated_at` might not move when a person changes that channel's reply mode. A refresh keyed only on the timestamp can miss either of these changes.